**Q: I keep seeing something called SuperMe among the Claude plugins. What is it?**

SuperMe is a plugin listed in the Claude marketplace on claude.com. Its listing carries the tagline "Think it through with the people who've done the work." According to that listing, the plugin brings perspectives from top operator profiles in three areas: product, growth and marketing. You ask for advice, ideas or feedback on a work question, and the listing says you then see those perspectives from people who have done the work. That description, including the "top operator" label, is the listing's own wording. The plugin comes with skills for topics such as fundraising, hiring, getting customers and evaluating metrics.